**Starting over on a control is not always possible**

A member might plan to wipe an attestation and then attest afresh on the same control. That plan can fail on claude.ai's Security posture page, since attesting again is not always offered afterward. The first half of the plan, **Clear attestation**, has already had its effects by then: an attestation that was in effect has ended, and its comment is deleted with no way to reverse the deletion.